**Total beginner with Claude's agent workflows. What's the signal for lighting up a green "running" dot?**

Use `workflow_run.status_running`. In Claude Managed Agents (beta), an agent can write a workflow, a program that runs many agents, and each execution of it is a workflow run. The run is announced by `workflow_run.created`, but its work can begin a while later, and `workflow_run.status_running` marks that moment.

Expect the event more than once for some runs. It's sent again every time a run resumes after pausing at the session's budget, and each time your dot should go green. Interrupts are the weak spot: a run that resumes after an interrupt might not send `workflow_run.status_running`, so its absence there doesn't prove that the run is still paused.